A community radio station wants one-line intros for each song in its overnight playlist. The volunteer who maintains the scheduler knows Python, has the station's AWS credentials in her environment, and needs the shortest working call to start from.

Claude in Amazon Bedrock fits, since it serves the Messages API with AWS authentication and billing. She installs the Python SDK with its `bedrock` extra:

```bash
pip install -U "anthropic[bedrock]"
```

The client class `AnthropicBedrockMantle` is imported from `anthropic` and takes the region as `aws_region`:

```python
from anthropic import AnthropicBedrockMantle

client = AnthropicBedrockMantle(aws_region="us-east-1")

message = client.messages.create(
    model="anthropic.claude-opus-5-5",
    max_tokens=1024,
    messages=[{"role": "user", "content": "Hello, Claude"}],
)

print(next(block.text for block in message.content if block.type == "text"))
```

The model ID `anthropic.claude-opus-5-5` selects Claude Opus 5.5, for which the station's AWS account needs Amazon Bedrock model access enabled. The last line prints the first text block of the reply.